**If my `UserPromptSubmit` hook blocks a custom slash command in Claude Code, do the shell commands embedded in that command still run?**

Not from version 2.1.299 on. Claude Code 2.1.299 (October 14, 2026) changed `UserPromptSubmit` hooks, which run on a prompt you submit and can block it, to run before a skill or custom slash command expands. Because the hook now goes first, blocking the prompt also stops the shell commands embedded in the skill or command.

Skill authors have a related timing change to plan for. A `UserPromptSubmit` hook declared in a skill's own front matter first runs on the prompt after the one that invokes the skill, so it doesn't check the invoking prompt.